**`SDKInformationalMessage` after a hook timeout (Claude Agent SDK)**

`SDKInformationalMessage` is an object that can appear in the message stream of a Claude Agent SDK session. One is included the first time a `Stop` or `SessionStart` hook callback times out in the main session, and it says that the app driving the session didn't respond. It does not repeat on every timeout: while the app stays unresponsive, at most one such message arrives per hook type.